A teacher who builds small tools for her school wants Claude to list her class whiteboards on Zoom and open one of them. Before creating a Zoom app she asks which kind of login is actually known to work, because she has little time for trial and error.

The `zoom-mcp/whiteboard` skill in the partner-built Zoom plugin (anthropics/knowledge-work-plugins) names user OAuth with Whiteboard scopes as the verified working path. The skill states this for two Zoom Whiteboard MCP tools: `list_whiteboards`, which discovers the whiteboards she can access, and `get_a_whiteboard`, which is called with a specific `whiteboard_id`.

She therefore obtains a user OAuth access token that carries the two read scopes, `whiteboard:read:list_whiteboards` and `whiteboard:read:whiteboard`. The verification that the skill reports covers those two read tools.